A ski resort's guest-services agent collected five bug reports in its first week. The connection dropped, a redeploy lost a conversation, an exception in the lift-pass lookup stopped everything, and so did one failed reply. Finally, a lesson was booked although the call had been interrupted while a supervisor was still deciding.

All five are known limits of the simple TypeScript streaming loop for custom tools in Claude Managed Agents. That example doesn't handle dropped streams or restarts, it stops on a tool error or a failed send, and it still runs a tool if an interrupt closes the call before the tool starts.

Anthropic's reference custom tool loop handles every one of these cases, so the resort can adopt it rather than patch each bug. It needs `@anthropic-ai/sdk` 1.19.0 or later. A tool running when the process died runs again, so the booking tool must be safe to repeat.